**`external_user_details` and the legacy beta headers**

`external_user_details`, the body parameter that carries a platform's stated details about the entity behind a user profile, has a version restriction on the Claude API's Update User Profile endpoint (`POST /v1/user_profiles/{user_profile_id}`). It is not accepted under either of two legacy beta headers:

- `user-profiles-2026-03-24`
- `user-profiles-2026-08-18`

A request made under one of them therefore cannot change values such as `account_status` through this parameter.